**Am I right that a Claude cookbook's ending can be flagged just for ignoring the learning objectives it promised at the start?**

You are. Not mapping back to the stated learning objectives is one of three conclusion anti-patterns in the cookbook-audit skill, which Claude uses to review notebooks in Anthropic's claude-cookbooks repository. The other two are generic summaries, such as "We've demonstrated how the SDK enables...", and simply restating what the notebook did without offering guidance. In place of these, the skill prefers actionable guidance on applying the lessons to the user's specific context.